A higher bill per ticket bought no extra accuracy in one migration Anthropic measured on a support-desk evaluation. The newer model was Claude Opus 5, and the prompts it ran had been written for Claude Opus 4.8. This is the risk of swapping models while leaving prompts as they are: spend can rise after the upgrade. The step that was missing is a prompt audit, a review of the prompts against the current model to find wording meant for the earlier one.